A developer maintains a Python service that drafts long insurance claim summaries on Claude Fable 5.1. She has heard that the newer model costs less and wants to know the first code change needed to try it.

The migration from Claude Fable 5.1 to Claude Fable 5.2 begins with the model ID, the string that tells the Claude API which model handles a request. She replaces `claude-fable-5-1` with `claude-fable-5-2`:

```python
model = "claude-fable-5-1"  # Before
model = "claude-fable-5-2"  # After
```

She is right about the price. Claude Fable 5.2 charges $8 per million input tokens and $40 per million output tokens, against $10 and $50 for Claude Fable 5.1. The new ID is only the first step, since four changes from Claude Fable 5.1 can break existing code and need a review before she ships.